Explicit context-budget counts, such as a countdown of remaining tokens that an agent harness displays to the model, are best left out of what Claude Fable 5 sees wherever that is possible. A visible countdown is the most frequent trigger for an occasional behavior in very long sessions: Claude Fable 5 suggests opening a new session, offers to summarize and hand off, or trims its own work. When a harness cannot avoid showing the count, a reassurance in the prompt helps.